**We're about to make our first hire in a state where we've never had employees. I've practiced employment law for years but don't know that state well. Will the offer review in Anthropic's employment-legal plugin do the deep research for me?**

Not on its own. The `/hiring-review` skill, in the employment-legal plugin of the claude-for-legal GitHub repository, says that it does not research a new jurisdiction in depth by itself. It flags that research is needed and uses the `wage-hour-qa` skill or outside counsel to fill in.

A jurisdiction counts as new when it is missing from the jurisdiction table in the plugin's CLAUDE.md configuration file. In that case Claude is told to raise this flag: "First hire in [state]. The jurisdiction table doesn't cover this. Research needed before offer goes out." Plan for that research, through `wage-hour-qa` or outside counsel, before you send the offer.